A new hire edits her project's container settings to include Claude Code, saves the file, types `claude` in the terminal and finds that nothing is installed. Closing and reopening the terminal doesn't help.

Saving `.devcontainer/devcontainer.json` is only the first step. After the Claude Code Dev Container Feature is added to that file, the dev container, which is the isolated Docker environment her editor connects to, has to be rebuilt. In VS Code she opens the Command Palette with `Cmd+Shift+P` on Mac or `Ctrl+Shift+P` on Windows and Linux, then runs **Dev Containers: Rebuild Container**.

Colleagues on other tools use that tool's own rebuild action, whether they work in GitHub Codespaces, the Dev Containers CLI or another IDE. After the rebuild, she opens a terminal in the container, runs `claude` and follows the authentication prompt.